**An older Vertex project that has never seen the thinking-signature error**

A Vertex project that began using Claude before August 31, 2026 may edit conversation history on Claude Opus 5.5 and see no rejection so far. That record proves little: earlier Vertex projects and Amazon Bedrock accounts might or might not get the error. For ones that first used Claude there on or after that date, the possible error applies when `prefix_mismatch_behavior` is unset. Old or new, the remedy is identical, ending with an application that stops editing history. The error in question is the history-editing 400, "The block is bound to a different conversation".